`svid.Marshal()` produces the string that a Go token provider returns to the Anthropic Go SDK for SPIFFE federation with the Claude API. The surrounding code uses go-spiffe v2's `workloadapi` and `svid/jwtsvid` packages. The source is opened once and closed with `defer`, and the provider fetches a JWT-SVID (the workload's signed token), returning an empty string and the error on failure:

```go
source, err := workloadapi.NewJWTSource(ctx)
if err != nil {
	panic(err)
}
defer source.Close()

fetchJWTSVID := func(ctx context.Context) (string, error) {
	svid, err := source.FetchJWTSVID(ctx, jwtsvid.Params{Audience: "https://api.anthropic.com"})
	if err != nil {
		return "", err
	}
	return svid.Marshal(), nil
}
```